With Anthropic's text watermark, there is nothing to add to a Claude API request: text generated by a supported Claude model carries the mark, and requests need no change to get it. One caveat concerns sampling parameters. On Claude Opus 4.6, Claude Sonnet 4.6, Claude Opus 4.5, Claude Sonnet 4.5, Claude Haiku 4.5, and Claude Opus 3 (model access on request), setting `temperature`, `top_p`, or `top_k` to a non-default value might leave the output unwatermarked, so requests that depend on the mark should omit them.